**What `--load-baseline` compares**

`--load-baseline`, a load-test flag of the MCP Inspector, checks four figures of the current run against a saved summary. Three are compared by relative change: p50 latency of the successful calls, p99 latency of the successful calls, and `okThroughput`, the number of calls per second that succeeded. The fourth, the error rate, is compared in percentage points. A healthy baseline usually has an error rate of `0`, and a relative change measured from zero would be infinite.